**Q: Our company runs its HR and payroll through Remote. Is there any way to reach that from Claude Code?**

Yes. The Claude marketplace on claude.com lists a plugin named Remote.com, and its listing describes it this way: "Access Remote's HR, payroll, contractor, time-off, and expense tools directly from Claude Code via the Remote MCP server." The Remote MCP server is the connection through which Claude Code reaches those tools. Five areas of Remote are named in that description: HR, payroll, contractors, time off and expenses. The plugin also bundles skills, among them remote-payroll-and-payslips for viewing payslips and remote-time-off-workflow for handling leave requests.